# Briefing for administrators: Claude Code 2.1.326

**Audience:** people who manage Claude Code settings and policy for an organization.

**HIPAA configuration.** In organizations that use the Claude Code + Cowork HIPAA configuration, terminal and VS Code sessions start in auto mode by default as of 2.1.326. The `disableAutoMode` setting turns this off. On a direct Anthropic API connection, the server-side classifier now checks auto mode actions for these organizations, as it does for other organizations.

**Server-managed default mode.** A session that starts in auto by default does not necessarily stay there. Once settings load, it takes the server-managed `defaultMode`. It goes to Manual mode instead when settings fail to load with no stored copy and policy either fails or requires it.

**Rolling out `managed-mcp.json`.** If this file, which an administrator adds, appears while a session is running, it may apply at the next check. Full effect needs a restart, so users with open sessions should restart them after the file is deployed.

**Messages your users will see.** Three errors were rewritten in this release:

- `CERT_SIGNATURE_FAILURE` now suggests a possible cause after a CA (certificate authority) renewal and states what IT can change.
- The notice that a team's pooled group budget is used up now includes when the budget resets.
- An API refusal of a Console sign-in now directs the user to run `/login` and no longer points to an admin setting.